Your team has 7 calendar days to respond to a Safety Case in Enterprise Frontier Safeguards (beta), and the answer date in a Safety Notice from Anthropic adds no time to that window. Answering a notice takes one of two routes. A question goes to your Anthropic account team, while a `response_requested` notice is met by writing the response file for the Safety Case. The requested answer time, which can be `null`, appears in the notice's `respond_by` field.